A junior analyst at a research boutique is told to produce the firm's first report on a company nobody there has covered before. She wants to know whether a ready-made structure exists for the whole job.

Anthropic's GitHub repository anthropics/financial-services has one: the initiating-coverage skill in the equity-research vertical plugin. It creates institutional-quality equity research initiation reports, meaning first-time coverage of a company, through a 5-task workflow:

1. Company research
2. Financial modeling
3. Valuation analysis
4. Chart generation
5. Final report assembly

Each task produces its own deliverable, such as a markdown document, an Excel model, charts or a DOCX report, and each is executed separately with verified inputs. The repository's README adds that its agents draft work product for review by a qualified professional and do not make investment recommendations.